Buried in a logistics company's codebase is a branch that was meant to show order details as they arrive. A past developer added a streaming flag to the call that turns Claude's reply into an `Order` object, and the branch crashed every time someone tried it:

```python
client.messages.parse(..., output_format=Order, stream=True)
```

Nobody on the team had misconfigured anything. In the Anthropic Python SDK, `parse()` is the helper that returns structured output as a given type, and it always performs a non-streaming request. Its `stream` argument never worked, so version 1 of the SDK (the upgrade from `0.x`) removed it from both `messages.parse()` and `beta.messages.parse()`.

If the team only needs the finished object, they delete `stream=True` and keep `parse()`. If they want streaming, they switch to the helper `client.messages.stream(..., output_format=Order)`, which supports the same structured output types.